**Q: I typed `/ship` in Claude Code and got "GitHub CLI (gh) isn't installed". I already have git set up, so why does it want something else?**

For GitHub, Claude Code's `/ship` (which opens a pull request) and `/steward` (which has Claude keep working on a pull request that's already open) go through the GitHub CLI, the `gh` program. The message tells you that `gh` is missing, and the related message `GitHub CLI (gh) isn't signed in` calls for the same fix. Install `gh`, then sign in from your shell:

```bash
gh auth login
```

Once the login is done, go back to Claude Code and run `/ship` or `/steward` again.